**I'm about to have Claude Code refactor our payment module, and I'm nervous about how much it might touch. Can I see which files are involved before anything changes?**

Use plan mode. For larger or riskier changes, plan mode in Claude Code shows you the file list before any edits happen, which is the preview you're after.

Claude Code's prompt library also has a prompt for planning a multi-file change before touching code, and it happens to match your case closely:

```text
plan how to refactor the payment module to support multiple currencies. list the files you would change, but don't edit anything yet
```

Replace the goal with your own refactor before sending it, then check the listed files against what you expected.